**Is the pipeline agent paying off?**

An early sign that Claude Code is helping in CI/CD is how many pipeline failures get triaged with no human paged; the pipeline logs supply that share. Longer-term results show up in data that CI systems and deployment tools already produce, namely the DORA (DevOps Research and Assessment) measures. The AI-native SDLC playbook treats the first as its leading indicator and the second as its lagging indicator.